Claude Sonnet 5.5 is the model that Anthropic told users to switch to in its claude.com changelog entry of November 24, 2026. The entry announced that Claude Sonnet 4.6 would leave the model selector on Free, Pro, Max, and Ultra plans on December 8, 2026, and gave this advice: "Switch your chats to Claude Sonnet 5.5 before then."